**Q: I'm new to Zoom's API and want my app to put people on a task, see who's on it and take them off again. What permissions do I ask for?**

A: Those permissions are called granular OAuth scopes, and the Zoom Tasks assignee endpoints have one for each action. The scopes reference in the partner-built Zoom plugin for Claude (anthropics/knowledge-work-plugins) lists them as follows:

- Add assignees to a task: `tasks:write:assignees`
- Get assignees of a task: `tasks:read:assignees`
- Remove an assignee from a task: `tasks:delete:assignees`

Each one is also available with an `:admin` suffix: `tasks:write:assignees:admin`, `tasks:read:assignees:admin` and `tasks:delete:assignees:admin`. All three use the plural `assignees`, including the scope for removing a single assignee.